**When did Claude come to Android phones?**

Anthropic announced the Claude Android app on July 16, 2024. With that announcement, Claude was available on three platforms: the web, iOS and Android. Anthropic described the Android release as bringing full vision, multilingual and reasoning capabilities to Android users, so the app was presented as working the same way Claude already worked on iOS and in the browser. The Android app is distributed through Google Play.